One lane per thread is how a multiagent Claude Managed Agents session is laid out in the Console session viewer, which Developers and Admins can use. That lane display is the timeline minimap. To look more closely at a single thread, you can switch to it, read its status and context size, and view a chart of context size for whichever thread is current. These controls belong to the **Threads** tab in the Inspector side panel.